Checking whether a Zoom app's event subscriptions are in place can be done in code, even though the subscriptions themselves are configured in the Marketplace portal when the app is created. That is the position of "Meeting Details with Event Subscription", a guide in the partner-built Zoom plugin for Claude in anthropics/knowledge-work-plugins. The check is a request authorized with a bearer access token, and it lists the app's webhook subscriptions from `https://api.zoom.us/v2/webhooks`.

```javascript
// List webhook subscriptions for your app
const response = await fetch(
  'https://api.zoom.us/v2/webhooks',
  {
    headers: { 'Authorization': `Bearer ${accessToken}` }
  }
);
```